A platform that sends a new customer's Claude requests through a workspace with Enterprise Frontier Safeguards (EFS) on may see Anthropic refuse them if the customer's user profile has not yet been approved for EFS. Obtaining that approval begins with an eligibility check, continues with creating a user profile and marking it as eligible, and then requires waiting for Anthropic's decision. Those are the first three steps of standard EFS customer onboarding.